The saas-msa-review skill in Anthropic's commercial-legal plugin tells Claude to check the `## Matter workspaces` section of the practice-level CLAUDE.md. If `Enabled` is `✗`, which is the default for in-house users, Claude is to use practice-level context and skip the matter machinery. If workspaces are enabled but no matter is active, Claude is to ask:

> "Which matter is this for? Run `/commercial-legal:matter-workspace switch <slug>` or say `practice-level`."